**Q: I came across this Python tool function for the Claude API. Why check for an empty format? Would Claude really send one?**

```python
def get_current_datetime(date_format="%Y-%m-%d %H:%M:%S"):
    if not date_format:
        raise ValueError("date_format cannot be empty")
    return datetime.now().strftime(date_format)
```

That specific error is unlikely. The `if not date_format` check ensures that Claude can't pass an empty string as the date format, and it raises `ValueError("date_format cannot be empty")` if that happens.

Its main value is as a demonstration. Tool functions, the Python functions that Claude calls when it needs extra information, should validate their inputs and provide helpful error messages. Claude can see those messages and might retry with corrected parameters. The same pattern fits other tools, such as a weather function that rejects an empty location.